**Get Bundle Repositories (Claude Tag API, beta)**

Get Bundle Repositories reports the GitHub repositories to which a Claude Tag Bundle, an object attached to Slack channels or workspaces, gives Claude write access or read-only access. Repositories appear under their current names.

```
GET /v1/organizations/claude_tag/bundles/{bundle_id}/repositories
```

Two kinds of access are left out of the response of this beta endpoint: access to the repositories of a personal account, and access that Claude's GitHub App cannot use now.